Risks, roadblocks and open questions across projects, portfolios and goals can be identified in status updates that Asana drafts automatically. Anthropic's customer story lists this capability among the key features for which Asana AI, the company's AI offering, relies on Claude. The feature that produces these drafted updates is named Smart status.